Attaching a customer-managed key to a workspace, or enabling the beta Enterprise Frontier Safeguards for it, starts a record of Anthropic personnel access to covered data for that workspace. This holds on Claude Platform, Claude Models on Google Cloud (Anthropic managed) and Claude Platform on AWS. On the first two platforms, switching off Anthropic Human Review for the workspace has the same effect. The feature behind the record is Access Transparency, and after it activates there is no way to disable it.